A tech lead named Helen hesitates when a junior developer asks to let Claude Code run SQL against the team's CockroachDB cluster. Her worry is simple: a careless statement could wipe out data, and a poorly written SQL file could slip into the repository.

The CockroachDB plugin for Claude Code has built-in safety hooks, which are checks that run at set moments. According to the plugin's marketplace listing, there are two such moments. The hooks validate SQL before execution, and they check SQL files after edits. Their stated purpose is to prevent destructive operations and catch anti-patterns. The first check bears on Helen's fear about a statement reaching the cluster, and the second bears on her fear about bad SQL being saved in a file.